**What's the exact shape for saving a hillclimb objective?**

It is a `goal` object in `_state.json`, the state file of the `/claude-api hillclimb` workflow, with the keys `target`, `direction` and `hold`. This one lowers cost while holding accuracy:

```json
"goal": {"target": "cost_usd", "direction": "lower", "hold": ["accuracy"]}
```

Here `target` names the field being moved, `direction` says which way it should go, and `hold` lists what should stay put. Write it down as soon as the goal for your Claude app is agreed. If the record is missing, a resumed session can silently go back to climbing the score. A cost goal like this one also needs `cost_usd` in the file's `perf_fields`.